Which web or connector calls did a subagent make after Claude delegated work to it in a cloud session? A Claude Enterprise chat retrieved with Get chat messages won't say: it holds the delegation, the result, and whatever files and artifacts the subagent created or sent. The remaining tool calls are available through the Compliance API in the remote session transcript. Nothing there labels them as coming from a subagent, and calls nested in a skill or a further subagent that it ran may be absent.